**Decision guide: which Claude model should summarize your legal documents?**

Begin with Claude Opus 5.6 (`claude-opus-5-6`). Anthropic recommends it as the starting point for legal summarization on Claude Platform because these summaries must be accurate. Try a smaller model such as Claude Haiku 5.5 (`claude-haiku-5-5`) when your documents are long enough, or numerous enough, that cost becomes a concern.

These prices frame the choice, in USD per million tokens:

| Model and condition | Input | Output |
| --- | --- | --- |
| Claude Opus 5.5 | $4.00 | $20.00 |
| Claude Opus 5.6 | $4.00 | $20.00 |
| Claude Haiku 5.5, prompt at or under 100,000 tokens | $0.10 | $0.50 |
| Claude Haiku 5.5, prompt over 100,000 tokens | $0.50 | $2.50 |

The two Opus rows match, so an estimate built for Claude Opus 5.5 can guide a Claude Opus 5.6 project. Treat it as approximate, since the two models can produce different token counts. The last row shows the long-prompt prices, which Claude Haiku 5.5 charges once a prompt passes 100,000 tokens.

To see the gap at scale, consider Anthropic's estimate for 1,000 sublease agreements of 300,000 characters each, at 108,000 input tokens per agreement. Claude Opus 5.5 comes to $556.00 USD, made up of $432.00 for input and $124.00 for output. Claude Haiku 5.5 comes to $61.75 USD, made up of $54.00 for input and $7.75 for output. The Haiku figure uses long-prompt prices because every agreement in that job is over the threshold.